An architect moved her firm's hospital-design project to the new version of projects (beta) in mid-November 2026. Later, the finance team tells her its Claude spend is no longer landing under the job's charge code.

That charge code is a project tag, a beta feature on Claude Enterprise plans. Upgrading a project to the new version copies its tags, but projects upgraded on or before November 30, 2026 may need their tags added again. Since hers falls in that window, she should check the project and re-add the tag if it's missing. On the new version, only the project's creator can tag it, so this falls to her if she created it. A re-added tag takes about two hours to take effect, and spend from before then doesn't count toward it.